On sample size, the statistical-analysis skill in Anthropic's Data Analyst plugin warns that small samples produce unreliable results even when p-values are significant. Its rule of thumb for proportions is at least 30 events per group for basic reliability. Detecting small effects, such as a 1% conversion rate change, may need thousands of observations per group. When a sample is small, Claude is told to say so, for example: "With only 200 observations per group, we have limited power to detect effects smaller than X%".